**Q: I manage a small security team, and my impression is that Anthropic thinks AI-assisted attacks are already happening and should change how teams like mine get measured. Is that a fair reading?**

Yes, that matches what Anthropic wrote in its description of the webinar "The State of Cybersecurity: What Frontier AI Changes for Security Leaders," scheduled for Nov 5, 2026. The description puts the claim in the present tense: "Attackers now use AI to find and exploit software vulnerabilities, and security teams are under pressure to find and fix them sooner." Anthropic then draws a consequence for management, saying that this changes how security programs set priorities and how they measure their teams.